**Who gives the "AI as an Engineering Leadership Multiplier" webinar, and when is it?**

Sudheer Anne, Head of Engineering, Capital at Stripe, is the featured speaker. The webinar is listed on claude.com with a date of Oct 8, 2026, from 12:00 to 1:00 PM PT, which makes it a one-hour session. It belongs to the series called Guest Lecture: Leadership in Engineering. That series carries a disclaimer: the views expressed are the speakers' own, not Anthropic's. What Sudheer Anne says in "AI as an Engineering Leadership Multiplier" should therefore be attributed to the speaker, even though the listing appears on claude.com.